**Glean connector: people, documents, email and meetings**

The Glean connector does more than general search, according to its listing in the Claude marketplace. It can find employees by name, by role or by expertise. It can read specific documents. For email, it can access messages in both Gmail and Outlook. The listing also says that the connector can look up meeting details. These capabilities come to Claude through Glean's Remote MCP server.